**Two Markdown files that look alike**

For a greenhouse-monitoring service, a developer copies the agent's Markdown file as a template for the nightly job and leaves the same personality text at the bottom, assuming it plays the same role in both.

It does not. With `ant apply` (Anthropic CLI, `ant` 2.18.0 or later), Claude Managed Agents agent and deployment files can both be Markdown with frontmatter, the block between `---` lines, but the parts mean different things:

| File | Frontmatter | Markdown body |
|---|---|---|
| `agents/summarizer.md` | agent config (YAML) | system prompt |
| `deployments/nightly.md` | deployment create body | message that starts each run |

Text describing how the agent should always behave therefore goes below the frontmatter of the agent file. The deployment's body holds the request, for example "Summarize today's sensor readings." Its frontmatter can name the agent by relative path: `agent: ../agents/summarizer.md`.